# Walkthrough: rationing harness text after tool results (Claude Sonnet 5.5, Python)

Claude Sonnet 5.5 sometimes treats legitimate text as prompt injection, meaning malicious instructions smuggled in through content it reads. The triggers all place text immediately after tool results: a harness token countdown, instructions or context added on every step, or user messages sent partway through a multistep turn. The first two can fire on each tool call. An occasional one-turn reminder appears far less often, and this plain Python helper keeps it occasional.

```python
REMINDER = (
    "The user hasn't heard from you in a while: "
    "say in a few words what you're doing, then continue."
)

class SilenceTracker:
    def __init__(self):
        self.quiet_steps = 0
        self.sent = 0

    def should_remind(self, user_saw_update):
        if user_saw_update:
            self.quiet_steps = 0
            self.sent = 0
            return False
        self.quiet_steps += 1
        if self.quiet_steps >= 5 and self.sent < 3:
            self.quiet_steps = 0
            self.sent += 1
            return True
        return False
```

Call `should_remind` once per tool-calling step, passing true when the step gave the user text or a progress update. On a true result, append `REMINDER` after the latest tool results as a turn-scoped system message, which is in beta. Five is an example threshold, so raise it if the model reacts to the reminder with suspicion. The cap reflects the advice to quit after two or three reminders while a turn stays quiet. Reminders already sent remain in later requests, keeping the prompt cache and preserved thinking intact.

At `high` effort, with a tool for messaging the user available, this reminder makes Claude Sonnet 5.5 update more frequently and shortens its longest silences without measurably changing task quality.

The helper prints no budget countdown, since interactive sessions with mid-turn typing should omit a harness-made one. Task budgets (beta) add a similar countdown and haven't been seen to trigger the misread. If it appears while one is set, try the session without it.